**Single process or split: two deployments of the CopilotKit finance assistant**

The Claude Managed Agents × CopilotKit finance assistant, a quickstart in anthropics/claude-quickstarts, has two pieces: a static frontend built into `web/dist` and a Node server that streams replies over SSE (server-sent events). They can be deployed together or apart.

| | Single process | Split |
| --- | --- | --- |
| Hosts | Railway, Render, Fly.io, a VPS, any Docker host | Frontend on Vercel, Netlify or Cloudflare Pages; server on any Node host |
| Serving | One port for API and built frontend | `web/dist` as a static site, server separate |
| Settings named | `ANTHROPIC_API_KEY` and the three agent ID variables | `VITE_COPILOT_RUNTIME_URL` at build time, `ALLOWED_ORIGINS` on the server |

A single process starts with one line:

```sh
npm install && npm run build && npm start
```

In a split deployment, `VITE_COPILOT_RUNTIME_URL` (default `/api/copilotkit`) points at the server's `/api/copilotkit`, and `ALLOWED_ORIGINS` is set to the frontend's origin. Cloudflare Workers does not run the Express server, so Cloudflare's role is limited to the frontend on Pages.

The three agent ID variables are `ANTHROPIC_ENVIRONMENT_ID`, `ANTHROPIC_AGENT_ID` and `ANTHROPIC_AGENT_VERSION`, the last an integer. They serve platforms without a persistent disk. Their values are printed at server startup and kept in `claude-lock.json`, the lockfile written at provisioning. The variables count only when that file is absent, and a partial set is a boot error.

Neither layout adds auth, and every message spends the owner's API credits. `ALLOWED_ORIGINS`, a comma-separated list of CORS origins, allows all origins by default. The README advises setting it, keeping the URL private, or putting auth in front before sharing.